An export job finished ten turns ago, and the developer has since deleted its custom tool's definition from the Claude Messages API request. The next request sends only a user question, yet it's rejected. The job's first result, with `status: "running"`, is still in `messages` and still needs the definition. Removing the job's late result alone wouldn't help; restoring the definition does. The 400 error's path points to that running result, and its text includes `only when the call's tool is a custom tool that the request defines`.